# Planning notes: a changelog agent on our self-hosted Managed Agents server

**Goal.** We want an agent that reads a GitHub repository, follows our house style for changelogs, and hands back a finished file. It will run on our self-hosted Claude Managed Agents server, starting from the example agent in the hosted guide to accessing GitHub.

**Repository access.** The Git host has to be allowed in the server's settings before the agent can work in the repository. The example agent has a second requirement: `api.githubcopilot.com` must be on the server's allowlist for MCP servers.

**A later MCP connection.** If we connect the agent to our issue tracker's MCP server, its host goes on the same allowlist. Should that connection use OAuth credentials, we add the token endpoint's host too.

**House style.** We'll package the style rules as a skill. The prebuilt skills that appear in the hosted Skills examples aren't available on a self-hosted server, so we upload a custom skill. All of a skill's files sit in one top-level folder:

```text
changelog-style/SKILL.md
```

**Getting the file back.** Data enters and leaves a session in two ways: through the sandbox's working directory or through the Files API. Inputs that aren't in the repository and the finished changelog both travel by one of those routes.

**Testing risk.** A worker is the process that runs the agent's tools. The local experiment worker, started with `ant beta:worker poll`, doesn't clone a session's repositories. The session simply runs without them, and the client sees no error, so a test there would run without our repository. That worker also holds the environment key and runs all sessions' tools in one process, which limits it to local experiments.